Users of Jonas's video-archive tool stare at a frozen screen for minutes while a Model Context Protocol (MCP) server indexes their footage. His workaround has the client send a second request every few seconds asking how far along the job is.

MCP specification 2026-07-28 has a message for this purpose. `ProgressNotification`, with the method `notifications/progress`, is an out-of-band notification that tells the receiver about a progress update for a long-running request. As a JSON-RPC notification it expects no response. Its `params` are required and have the type `ProgressNotificationParams`.

```typescript
interface ProgressNotification {
  jsonrpc: "2.0";
  method: "notifications/progress";
  params: ProgressNotificationParams;
}
```

Jonas can have the server send these while the indexing request is running, and have the client listen for `notifications/progress` and refresh the screen when one arrives.